The sales-side and purchasing-side playbooks in the practice profile of Anthropic's commercial-legal plugin share one structure. Sales-side applies when the company is the vendor, and purchasing-side when it is the customer. Each has six subsections:

- Limitation of liability
- Indemnification
- Data protection
- Term and termination
- Governing law and venue
- The one thing

The template in the cold-start-interview skill describes the purchasing version as "Calibrated for purchasing — what we accept from vendors, not what we offer customers."